**Can I loop straight over `generateToolResponse()`'s content to find errors, or do I need checks first?**

Guard it first. With the beta tool runner in Anthropic's TypeScript SDK, verify that you have a message and that its `content` isn't a string before iterating over blocks. A block counts as a failure when its `type` is `"tool_result"` and `is_error` is set.

```typescript
for await (const message of runner) {
  const toolResultMessage =
    message.stop_reason === "tool_use" ? await runner.generateToolResponse() : null;

  if (toolResultMessage && typeof toolResultMessage.content !== "string") {
    for (const block of toolResultMessage.content) {
      if (block.type === "tool_result" && block.is_error) {
        console.error(`Tool error: ${JSON.stringify(block.content)}`);
      }
    }
  }
}
```

This version logs and continues, leaving the error to Claude. Throw an `Error` there instead to stop the loop.